**Briefing: designs, decks and documents in Claude conversations (September 16, 2026)**

*What changed.* Anthropic's changelog entry of September 16, 2026, labeled Beta and titled "Ask for designs, decks, and docs in any conversation," announced that a person using Claude can request a design, a deck (a slide presentation) or a document in any conversation. The Artifacts tab is a second place to make the same request. Once the result exists, there are two ways to change it: edit it with Claude, or edit it directly.

*How it looks for designs.* With this update, Claude Design, the tool for design work, operates inside conversations. The changelog illustrates this with a chat that asks for a holiday window sign. The Claude Design file for the sign opens on a canvas beside the chat.

*Who can use it.* Availability has two layers, and they should be kept apart. Artifacts are offered on every Claude plan, and that includes Free. The templates for Design, Slides and Docs are a narrower offering: as of the announcement they were in beta, and on paid plans. A person on the Free plan therefore had Artifacts but was outside the beta for those three templates.

*Status.* The entry describes a beta as it stood on September 16, 2026.